**Question:** I'm writing a runbook for creating our Enterprise Frontier Safeguards workspace. If the Console asks about end users and we say No, what happens next?

**Answer:** Settle the answer properly first. When the Claude Console asks a question about your end users during creation of an Enterprise Frontier Safeguards (EFS) workspace, you answer it with the test for promptable and non-promptable offerings.

After a **No**, the workspace needs a user profile for your whole application. You have two options: pick such a profile, or let setup create one, which sends Anthropic your answer. Write this part of the runbook as conditional, since it applies only if the page shows the question.